**Claude Platform on AWS and Claude Models on Google Cloud: usage metrics**

Claude Platform on AWS and Claude Models on Google Cloud (Anthropic managed) are two deployment options on which Anthropic can link the usage metrics of Claude Desktop on third-party (3P) to the organization's workspace. An organization running the app on either of these two should expect that Anthropic is able to associate its usage metrics with that workspace.